# Browser or Slack: two forms of the same Managed Agents analyst

The research analyst from the Chat SDK × Claude Managed Agents quickstart (`managed-agents/chat-sdk` in anthropics/claude-quickstarts) exists as a browser demo and as a Slack template, `vercel-labs/cma-chat-sdk`. Vercel's Chat SDK supplies the chat layer. The quickstart's README characterizes it as one type-safe handler with 15+ adapters, ranging from Slack and Teams to Discord and WhatsApp.

| | Browser quickstart | Slack template |
|---|---|---|
| Chat surface | Chat SDK web adapter | Slack |
| Platform setup | None: no Slack or WhatsApp app, webhook verification or tunnel | The Vercel deploy flow helps create a Slack app and a Redis store |
| How settings are supplied | npm scripts read `.env` via `--env-file-if-exists` | The deploy flow asks for them |
| `ANTHROPIC_API_KEY` | Optional; after `ant auth login` the SDK discovers CLI credentials | Requested during deploy |
| `CLAUDE_AGENT_ID` and `CLAUDE_ENVIRONMENT_ID` | Required; printed by `npm run setup` | Requested during deploy |

In the browser version, Anthropic auth is the sole credential. For the Slack template, the three requested values come from the Claude Console, and the agent and environment IDs can alternatively come from the template's setup script.

Slack is the port that has already been done. Reaching any other surface takes two things: setting up that platform's app by following the adapter docs at chat-sdk.dev/adapters, and swapping a few lines in `src/bot.ts`. The porting notes appear in `skill.md` under the heading "Two held streams, no webhooks". Broader design notes are kept in `CLAUDE.md` and `skill.md`.